A rollback target for self-hosted Claude Managed Agents can fail at startup because of a single option in the configuration for workload authorization grants, the beta feature that obtains OAuth access tokens for agents. The failure happens when that option has been set but the release doesn't include it. The option in question is `client_id`, nested under `agent_identity.wag`.